**Briefing: outside resources for Zoom Team Chat developers**

Beyond its own guides, the `build-zoom-team-chat-app` skill links to sample code, tools and support channels for people building Zoom Team Chat integrations. The skill belongs to the partner-built Zoom plugin in Anthropic's knowledge-work-plugins repository.

**Where apps live.** The skill identifies the Zoom App Marketplace, marketplace.zoom.us, as the place to create and manage apps.

**Sample code.** Five repositories in Zoom's GitHub organization are listed:

- `zoom/chatbot-nodejs-quickstart` is the Chatbot Quickstart, the official tutorial.
- `zoom/zoom-chatbot-claude-sample` is the Claude Chatbot, which shows AI integration.
- `zoom/unsplash-chatbot` is an image search bot.
- `zoom/zoom-erp-chatbot-sample` is the ERP Chatbot, an enterprise integration.
- `zoom/task-manager-sample` is the Task Manager, a full CRUD (create, read, update, delete) app.

**Tools.** The skill names three, each with one stated purpose. Cards can be designed visually in the App Card Builder at appssdk.zoom.us/cardbuilder. Webhooks can be tested locally with ngrok. API testing is the job given to Postman.

**Getting help.** Two Zoom addresses serve different needs, according to the skill. The Developer Forum at devforum.zoom.us is where developers ask questions, while Developer Support at devsupport.zoom.us is the official support channel.